Priya Raman is planning a small internal admin panel for her logistics company, and before she sketches any screens she wants to know which basic operations she can perform on the skills her team keeps in the Claude API.

The Claude API's beta Skills API offers four endpoints at the level of the skill itself. Two of them work on the collection at `/v1/skills`, and two work on one skill, identified by its `skill_id` in the path:

```
Create Skill   POST    /v1/skills
List Skills    GET     /v1/skills
Get Skill      GET     /v1/skills/{skill_id}
Delete Skill   DELETE  /v1/skills/{skill_id}
```

Priya can map her panel onto these four calls: an "add" button uses Create Skill, the overview table uses List Skills, a detail page uses Get Skill, and a "remove" action uses Delete Skill. The API is in beta.